A pub quiz generator began life producing plain text, with the marker `END` configured to halt generation after the last question. It now requests JSON that follows a schema, and the marker was never removed. One night the output breaks off inside a question containing the word "WEEKEND".

That marker is a stop sequence, a piece of text that ends generation. Combined with structured outputs on the Claude API, it cuts the JSON short only where the schema permits that text to appear. A string value, such as the question text, is such a place. At any other position, the text counts as output that doesn't match the schema.

Free-text quiz fields can contain `END`, so the developer should drop the leftover stop sequence if nothing else needs it. The generator should parse JSON only when `stop_reason` is `end_turn`.